Five minutes of documentation per coding session is, in the view of Anthropic's Founder's Playbook, "cheap insurance against architectural drift that compounds into an unmanageable codebase." The time goes to a short closing log entry that records the work built, the decisions made and the assumptions introduced, added to CLAUDE.md, the project's architectural context document. The opening routine matches it: reread the product's scope document, hand CLAUDE.md to the model, and state the task along with constraints or patterns to follow. The Playbook suggests packaging these opening inputs as a simple session template for Claude Code.